A piano teacher has just had Claude build her a practice-minutes counter in a chat, but it isn't on her phone's home screen yet. Custom widgets in Claude for Android (in beta on Pro, Max, and Ultra) can be placed in two ways.

From the chat, she finds the widget's card, taps "Allow" if it asks, picks a size, taps "Add to home screen," and confirms when her home screen asks.

From the home screen, she touches and holds it, taps "Widgets," finds Claude, adds Widget in the size she wants, and chooses her counter from the list.

She had also hoped to glance at the counter without unlocking her phone. That isn't what these widgets are for: they work in the default home app and aren't made for the lock screen.